# How to analyze a template the way ppt-template-creator does

The `ppt-template-creator` skill, from the financial-analysis plugin in the anthropics/financial-services repository, builds reusable skills from PowerPoint templates. Before writing anything, it measures the template. It marks extracting precise placeholder positions as critical, because those positions determine the boundaries of the content area. A placeholder is a slot that a slide layout defines, such as a title, subtitle or footer.

**1. Run the analysis code.** It opens the file with python-pptx and visits every placeholder on every layout:

```python
from pptx import Presentation

prs = Presentation(template_path)
print(f"Dimensions: {prs.slide_width/914400:.2f}\" x {prs.slide_height/914400:.2f}\"")
print(f"Layouts: {len(prs.slide_layouts)}")

for idx, layout in enumerate(prs.slide_layouts):
    print(f"\n[{idx}] {layout.name}:")
    for ph in layout.placeholders:
        try:
            ph_idx = ph.placeholder_format.idx
            ph_type = ph.placeholder_format.type
            # IMPORTANT: Extract exact positions in inches
            left = ph.left / 914400
            top = ph.top / 914400
            width = ph.width / 914400
            height = ph.height / 914400
            print(f"    idx={ph_idx}, type={ph_type}")
            print(f"        x={left:.2f}\", y={top:.2f}\", w={width:.2f}\", h={height:.2f}\"")
        except:
            pass
```

**2. Read the units.** Each division by 914400 turns a raw value into inches. The same divisor applies to `prs.slide_width` and `prs.slide_height` and to a placeholder's `left`, `top`, `width` and `height`.

**3. Read the types.** The skill refers to placeholder types by number: 1 is TITLE, 2 is BODY and 7 is OBJECT. An OBJECT placeholder deserves attention, since testing `ph.placeholder_format.type == 7` is how the skill locates the true start of content.

**4. Document four measurements.** Note where the title placeholder sits, where the subtitle or description line falls, and where the footer and source placeholders appear. The fourth measurement is the content area, which the skill defines as the space between the subtitle and the footer.